**Q: We retired an older way of building reports, but a few legacy projects still rely on it. Must I delete it from our Agent Skill?**

Deleting it is one option, and relocating it is the other. Anthropic's checklist for Agent Skills says a Skill should carry no time-sensitive information, with one exception: such material can sit in an "old patterns" section. Describe the current method in the main instructions of `SKILL.md` and move the retired one under its own heading:

```markdown
## Generate report
(current method)

## Old patterns
(retired method, kept for legacy projects)
```

Apply the same test to other details that go stale over time: remove them from the Skill or move them to that section.